A school district's newsletter tool uses an agent that drafts a digest each weekday at 7 AM. The developer switched the job off for a two-week holiday. Now he wants it back, and he worries that ten skipped digests will all be generated the moment he turns it on.

They will not be. His job is a scheduled deployment in Claude Managed Agents (beta), an agent that starts sessions on a cron schedule, and he had paused it. Unpausing in the Python SDK looks like this:

```python
client.beta.deployments.unpause(deployment.id)
```

The call clears `paused_reason`, the field that pausing had set to `{"type": "manual"}`, and the schedule picks up at its next scheduled occurrence. Triggers that fell inside the paused period are not backfilled. If he wants a digest right away, `client.beta.deployments.run(deployment.id)` creates a session immediately, outside the schedule.